Capping a model's effort in Claude Desktop on 3P hides every level above the cap and keeps the app from ever requesting those levels. The cap is one of `low`, `medium`, `high`, `xhigh` and `max`, and a value the app does not recognize is read as low. Separately, the picker formats a display name from the model ID unless custom text is supplied. In an `inferenceModels` entry, the cap is `maxEffort` and the custom text is `labelOverride`.

```json
{"name": "claude-opus-4-8", "maxEffort": "medium", "labelOverride": "Opus for drafts"}
```